Technicians use a smart-home installer's app to have an agent configure thermostats and locks. Sometimes the agent goes quiet, and the app cannot tell whether the job is done or waiting on the technician.

Claude Managed Agents answers this in the `session.status_idle` event. Its `stop_reason` field tells why the session stopped and what type of further action the user must take. An example payload:

```json
{
  "id": "sevt_456",
  "processed_at": "2026-04-07T04:27:43.197Z",
  "stop_reason": {
    "event_ids": [
      "sevt_123"
    ],
    "type": "requires_action"
  },
  "type": "status_idle"
}
```

Here `stop_reason` is an object with a `type` and an `event_ids` list. The type `requires_action` means that the session is blocked on a reply such as `user.tool_confirmation` (approving or denying a paused tool call) or `user.custom_tool_result`. The app should branch on `stop_reason.type` and prompt the technician instead of closing the job.